Priya runs platform engineering for a logistics company. One division uses Claude through AWS and another through Google Cloud, and she has been asking each team lead to email her the throughput caps on their workspaces. She wants to read those numbers directly.

The Claude API's List Workspace Rate Limits endpoint, `GET /v1/organizations/workspaces/{workspace_id}/rate_limits`, returns a workspace's rate limits, and it is callable on both Claude Platform on AWS and Google Cloud (Anthropic managed). What changes is the base URL and the authentication:

- On Claude Platform on AWS, the host is `aws-external-anthropic.$AWS_REGION.api.aws`, and the request is signed with AWS SigV4.
- On Google Cloud (Anthropic managed), the host is `claude.googleapis.com` with a project prefix in the path, and the request carries a Google Cloud access token as a bearer token.

By default the response shows only workspace-level overrides. Priya adds `include_inherited=true` to see values inherited from the organization too.